**Q: Our invoice parser has a tool that never executes. We force Claude to call it and read the arguments as data. What's the equivalent on Claude Fable 5.2?**

Use structured outputs, which you configure through `output_config.format` in the Claude API. Your tool exists only to extract JSON, and structured outputs are the replacement for that pattern on models that reject forced tool use.

Claude Fable 5.2 is one of those models: `tool_choice` `{"type": "any"}` and `{"type": "tool", "name": "..."}` return a 400. The same holds for Claude Fable 5.1, Claude Mythos 5.1 and 5.2, Claude Opus 5.5 and 5.6, and Claude Sonnet 5.5 and 5.6.

A tool that really does run is a different case. Keep it, use `{"type": "auto"}`, ask for the call in the prompt, and retry if no call is made.